Agents in Claude Managed Agents can use stored credentials during sessions, and those credentials are kept in a vault. To retrieve such a vault from a Terraform configuration, use the Anthropic Terraform provider, which is beta pre-release software in public beta. Running `terraform init` installs it from the Terraform Registry when the configuration uses this address:

```hcl
source = "anthropics/anthropic"
```

The provider's data source for looking up a vault is named `anthropic_beta_vault`.